A conference organizer has a sign-up form on her website and wants it to add people to a Zoom meeting, import a spreadsheet of names at once, and let staff change or remove sign-ups. Her developer checks the granular OAuth scopes reference in the Zoom plugin, a partner-built Claude plugin in Anthropic's knowledge-work-plugins repository. The people who sign up are called registrants, and each registrant endpoint has its own scope:

```
meeting:write:registrant          add a registrant
meeting:read:registrant           get a registrant
meeting:delete:registrant         delete a registrant
meeting:read:list_registrants     list registrants
meeting:update:registrant_status  update a registrant's status
meeting:write:batch_registrants   batch registration
```

All six are additionally listed with `:admin` and `:master` variants, such as `meeting:write:batch_registrants:master`. Batch registration is listed under its own scope, separate from the one for adding a single registrant.